A saved CAD file on its own, or a model held in some other CAD system, is not enough to generate variants with the Claude for Manufacturing plugin. The work needs desktop Autodesk Fusion with the relevant document open, since no alternative backend or file-only route exists. The skill concerned is design-space-explore, and its defined response to a missing Fusion connection is to state precisely what is required rather than run in a degraded form.